**Troubleshooting: a call to Claude Models on Google Cloud (Anthropic managed) fails, and local checks don't explain it**

*Symptom.* A request to Claude Models on Google Cloud (Anthropic managed), the Claude API that Anthropic runs and that you reach through a Google Cloud project, returns an error.

*Check the setup first.* Every project that calls the offering needs two services enabled: `claude.googleapis.com`, without which calls fail, and `anthropic-managed-claude.cloudpartnerservices.goog`, which attributes the project's usage to your subscription. Run this command with your own project ID and look for both names:

```bash
gcloud services list --enabled --project=my-project-id
```

Also confirm that the identity making the call holds the IAM role `roles/claude.user`.

*Escalate to the right company.* Two support organizations cover this offering, and each one owns a different set of problems.

- If the trouble lies in your Google Cloud account, in access, or in billing, contact Google Cloud Support at https://cloud.google.com/support. An access problem that remains after the checks above belongs here.
- If the trouble lies in Claude itself, contact Anthropic Support, described at https://support.claude.com/en/articles/9015913-how-to-get-support. Its scope includes the Claude models, errors returned by the API, and rate limits.

*A common misreading.* Because requests travel through a Google Cloud project, a team may assume that Google Cloud Support answers everything, including rate limits. It doesn't: rate limits on Claude Models on Google Cloud (Anthropic managed) fall under Anthropic Support. The opposite assumption is also wrong. Although Anthropic runs the API, a billing question about this offering goes to Google Cloud Support.